**What's the `container` object at the top level of my code execution response for? I've been ignoring it.**

It identifies the sandbox in which your commands ran, and you need it whenever a later request should continue there. The Claude API's code execution tool starts a new container for each request by default. To override that, read the `id` field of the top-level `container` object in an earlier response and pass that container ID back with your next request.

Ignoring it is fine for one-off jobs. For multi-step work, store it. Suppose `claude-opus-5-6` writes an intermediate file in the first request and a second request should build on that file: without the ID, the second request runs in a fresh container.